**Does the plain Claude SDK client filter out `fallback` blocks on its own?**

*My nightly eval script builds a bare client and resends saved transcripts. Some of them include these blocks from production.*

No. Removing `fallback` blocks, the markers of a handover between models, is done by the client-side refusal fallback middleware (beta), not by the base client. A client without it sends the history exactly as stored, blocks included, and the API then needs a `server-side-fallback` beta on that request.

Your script can either send that beta or use the middleware, which strips the blocks before the request goes out. The middleware handles only Create a Message calls made through the beta namespace, and an empty fallback list turns it off.